Planning a corporate training platform, Omar asks whether smaller group sessions, calls to a device by address, incoming streams and broadcasts have a place in the SDK his team chose.

In the Zoom Video SDK these features live in the Level 1 advanced helpers on `IZoomVideoSDK`. The Zoom plugin's Windows guide (anthropics/knowledge-work-plugins) names seven. `getNetworkConnectionHelper()` offers `getNetworkType()`. `getCRCHelper()` offers `callCRCDevice(address, protocol)`. `getSubSessionHelper()` offers `createSubSession(name)`, `joinSubSession(id)`, `leaveSubSession()` and `getSubSessionList()`. `getIncomingLiveStreamHelper()` binds, unbinds and starts an incoming stream through `bindIncomingLiveStream(streamKeyId)`, `unbindIncomingLiveStream(streamKeyId)` and `startIncomingLiveStream(streamKeyId)`. `getBroadcastStreamingController()` has `startBroadcast()`/`stopBroadcast()`, while `getBroadcastStreamingViewer()` has `joinBroadcast(channelId)`. Finally, `getRealTimeMediaStreamsHelper()` returns `IZoomVideoSDKRTMSHelper*`, with `startRealTimeMediaStream()`/`stopRealTimeMediaStream()`.

```cpp
sdk->getSubSessionHelper()->createSubSession(name);
```